**Q: The tunnel page in claude.ai has an expiry warning. Can that be our only monitoring for a Claude Enterprise MCP tunnel?**

It shouldn't be. The tunnel's page warns 30 days before the last valid connect token or certificate authority (CA) expires, and that leaves three gaps:

- The server certificate is never covered by the warning.
- The page stays silent while another install's token or CA lasts longer. One install of the tunnel stack can approach expiry with no warning because a different install holds a longer-lived credential.
- For the **Your own CA** option, 30 days is too late, because that CA must be replaced more than 90 days early.

Set your own reminder for each token, CA, and server certificate instead of waiting for the page.